Opening a fresh engagement in the litigation-legal plugin from Anthropic's claude-for-legal repository produces three files. A brief intake interview comes first, and `matter.md` is then written into the folder `matters/<slug>/`, where the slug names the matter. Alongside it, `history.md` and `notes.md` are seeded. All of this is triggered by one subcommand, shown here with an example slug:

```
/litigation-legal:matter-workspace new acme-msa-2026
```